Among the common tests listed in the statistical-analysis skill of Anthropic's Data Analyst plugin are three for two-way comparisons. The independent t-test compares the means of two groups when the data is normal. The z-test for proportions compares two group proportions, as with conversion rates and binary outcomes. The paired t-test compares paired measurements, such as before/after values taken on the same entities.